"We pushed 10 times more code than before, with fewer errors," said Justin Steele, co-founder of the nonprofit fundraising platform Kindora. He was describing the stretch in which his company went, within weeks, from having a working prototype to having a beta in users' hands. The change of pace dated from July 2025, the month Steele tried Claude Code.